**Q: I've built a first version of my agent and it sort of works. How do I go about making it better?**

Read what it produces, and pay closest attention to the failures. Anthropic's article "Building agents with the Claude Agent SDK," dated September 29, 2025, recommends testing an agent once you have gone through the agent loop (gather context, take action, verify work) a few times, to ensure it is well-equipped for its tasks.

The article says the best way to improve an agent is to look carefully at its output, especially the cases where it fails, and to put yourself in its shoes. The question to ask from that position is whether it has the right tools for the job.